Removing resources made during the "Ship Your First Managed Agent" workshop is not something Claude Code does with its own API calls. Deleting and archiving are left to `python cleanup.py`, which the workshop says handles them safely. The API key gets similar care: it must stay out of printed output, logs and pasted text, and out of any prompt, event or resource. Both instructions come from the rules in the workshop's CLAUDE.md file in anthropics/cwc-workshops.